Claude for Google Slides is the presentation part of Claude for Google Workspace, Anthropic's beta add-on for Google Docs, Google Sheets and Google Slides. It builds slides from the user's slides layout. It also edits whatever the user has selected, and it flags elements that overlap one another.